**`content_scan` on the plugin object versus the version**

On the plugin object in the Claude Enterprise Plugins API, `content_scan` describes only the served version, the one members receive. It says nothing about a waiting version, which is stored but unserved until its content scan clears. To see that scan, retrieve the version directly with an Enterprise Admin API key; the endpoint accepts the `read:plugins` scope:

```
GET /v1/organizations/plugins/{plugin_id}/versions/{version}
```

The waiting version is normally the plugin's newest one.